A developer who wants an agent session to keep revising its work until a grader confirms that it meets a rubric is looking for outcomes in Claude Managed Agents. Before building on the feature, that developer should know its release stage: on each model that supports them, outcomes are a beta capability. No model offers them outside beta, so the question "which model gives me non-beta outcomes?" has no answer, and the Managed Agents beta header `managed-agents-2026-04-01` is needed whichever model is picked.